The format consistency checks in datapack-builder, a skill from the investment-banking plugin in Anthropic's financial-services repository, verify how each kind of value appears in an Excel data pack. Financial data carries $ signs, while operational data carries none. Percentages read 15.0% rather than 0.15, and negative financial numbers are shown in parentheses. Headers are bold and left-aligned, numbers are right-aligned, and years are stored in text format.